Three reps on Priya's team at a medical-supply distributor give three different answers to the same question, and some of those answers are out of date. Anthropic's business development team relies on a sales knowledge base, which rep John Albert called a foundational piece of its inbound setup in an August 7, 2026 article. It is a single document holding the questions most commonly received in the sales inbox and the team's best answers, and Claude reads it before drafting any reply. Albert had Claude help create it by pointing Claude to the relevant sources of information. In the team's setup, Claude also continuously checks that the document is current and flags information that might be stale, which users can then validate.